The Claude Tag Bundle repositories API, part of the beta Claude Tag API for Claude Enterprise organizations, controls which GitHub repositories a Bundle opens to Claude in Slack. It fits three jobs: granting or removing a team's repositories from a pipeline, keeping a version-controlled list of the repositories Claude can use from Slack, and letting Claude read a repository while withholding write access. A change that happens only once is better handled by editing the Bundle in claude.ai.